Colin packages software for the Windows PCs at a county health department. He manages them with Intune, and he is about to write his own install scripts for Claude Desktop rather than ask each employee to install it.

For a Claude for Government fleet deployment on Windows, the Claude Desktop MSIX package is deployed machine-wide. Anthropic publishes Intune scripts and an offline installer, so Colin can start from those and set his own scripts aside.

Two other steps come before the package. The required values, including the bootstrap address that points the app at Claude for Government, go out first in Windows machine policy so that users land on the organization sign-in screen. Virtual Machine Platform, the Windows feature that Cowork needs, is enabled on each device before rollout, followed by a restart.